# Questions and answers: what goes to AWS Bedrock and what comes back

These questions cover the exchange between an application's server and AWS Bedrock (Amazon Bedrock) when the application uses Claude to generate chat replies.

**What does a request to AWS Bedrock include?**

It includes the user message and a model ID. The user message is the text the person entered in the chat interface. If someone types "Define quantum computing", that sentence is the user message.

**What is the model ID for?**

The model ID determines which model handles the request. Claude Haiku and Claude Sonnet are examples of models it can point to. Whichever model the ID names is the one that processes the request and writes the text.

**How would an application have Claude Sonnet answer instead of Claude Haiku?**

It would send the model ID for Claude Sonnet in the request. The choice of model travels with the request, alongside the user message.

**In what form does the answer arrive?**

AWS Bedrock responds with an assistant message. That message contains the text generated by the model that was chosen.

**How do the user message and the assistant message differ?**

They move in opposite directions and have different authors. The user message holds what the person wrote and goes to AWS Bedrock as part of the request. The assistant message holds what the Claude model generated and comes back from AWS Bedrock as the reply. For the quantum computing question, the assistant message would contain the model's definition of the term.